# Questions and answers: the environment route in Claude for Manufacturing

**What is the environment route?**
The Claude for Manufacturing plugin lets a plant hold its commercial rates either in a rates file, filled in through step 10 of the `onboarding` skill, or in environment variables. The second is the stricter option. The plant sets variables such as `MFG_LABOR_RATE` in the environment its Claude session runs in.

**How does the plant know that a variable was picked up?**
`onboarding` confirms that the value is readable and does so by name, never by value, with a statement like `"burden rate is set"`. The profile then records the state of that rate:

```markdown
- **Labor rate:** set in environment (MFG_LABOR_RATE)
```

**What happens if someone types a new number for that rate in step 10?**
Nothing is saved. Under the plugin's `secret-config.md` rules, a typed rate that is already set in the environment is not stored, is left out of the approval draft (where step 10 normally shows values for checking) and is not repeated. The skill says by name that the variable is set and wins.

**Where does the rate get changed, then?**
In the variable itself, and the skill says so.

**Does the environment also matter for connector credentials?**
Yes. Connector auth happens in Claude's connector settings or in the environment, and never in chat.

**What if a user pastes a token into the conversation anyway?**
The plugin does not accept it. The skill is to say that the credential has touched the transcript and therefore must be rotated, to point to connector settings or the environment for auth, and to state that nothing was done with it. The profile route that stores typed values is for commercial rates only.